Three copies of the same database-migration checklist exist at a dental scheduling company: one beside the code, one zipped for upload, and one ID in an agent's configuration. They drift apart constantly.

Claude Managed Agents (beta) lets the team keep only the first. A skill is a directory with a `SKILL.md` file of instructions, and skills stored under a GitHub repository's root `.claude/skills` directory become available when a session mounts that repository as a `github_repository` resource. Nobody uploads them, and nobody adds them to the agent's `skills` array (`Skills` in the C# and Go SDKs). This works in cloud sandboxes with the agent's `read` tool enabled.

The convenience carries a risk: the platform loads these skills at session start without a review step. Whoever can commit can change the agent's instructions, so the team should mount only repositories it trusts.